# Troubleshooting Atlassian connectors in Claude Tag

**A custom connector on `api.atlassian.com` won't save.**
Check the **Path prefixes** field. Although the form marks it optional, it is required for this host. Atlassian's gateway uses the cloud ID in the request path to choose the site that a request reaches, so Claude Tag needs prefixes for one site before it saves the connector. Look up the cloud ID at `https://<your-site>.atlassian.net/_edge/tenant_info` and add:

```text
/ex/jira/<cloud-id>/
/ex/confluence/<cloud-id>/
```

Use one cloud ID for both lines and write it in lowercase. The rest of a correct gateway form has **Basic** as the credential type, the dedicated Atlassian account's email as **Username**, the API token as **Password**, and `api.atlassian.com` under **Allowed websites**.

**The token doesn't work with the Jira & Confluence entry.**
Find out whether the token was created with scopes or is a service account token. The entry sends the token to your site's hostname, and Atlassian honors tokens with scopes, including service account tokens, only at the `api.atlassian.com` gateway. Create a token without scopes, or, if your organization requires scopes, connect through the gateway with the custom connector described above.

**A self-hosted instance doesn't fit the Jira & Confluence entry.**
The entry doesn't cover Atlassian Data Center, whose authentication is a personal access token sent as a Bearer header. Set the instance up as a custom connector: select the **Bearer** credential type and list the instance's hostname under **Allowed websites**.

**A Data Center custom connector can't reach the instance.**
When Claude Tag runs in an Anthropic-hosted environment, the Data Center instance must be reachable from the public internet.